**Where a warning badge in the eval report comes from**

Someone browsing the full `report.html` viewer for a Claude-powered app's eval may see a warning badge on one variant. It signals that a doubt was recorded during that round of `/claude-api hillclimb`, for example that an LLM judge's score climbed implausibly and might reflect a surface pattern in the outputs. The doubt is saved as data so that it travels with the variant it concerns. To raise such a badge, put a one-line string named `suspicious` in the round's `summary.json`.